The progress bar in a drone-survey reporting tool sometimes spins forever, even though the finished report is already on screen. It happens only when the connection recovers right around the end of the agent's work.

A Claude Managed Agents session's final event can appear in the `events.list()` history and then again on the live stream. If the live loop skips seen IDs with `continue`, it jumps past the exit checks for that event and never ends. Deduplication should gate only the handling. In this TypeScript loop, `stream` is the open session stream, `seenEventIds` is the `Set` filled from history, and `handle` is the tool's own function:

```ts
for await (const event of stream) {
  if (!('id' in event)) continue
  if (!seenEventIds.has(event.id)) {
    seenEventIds.add(event.id)
    handle(event)
  }
  // Outside the seen-ID condition
  if (event.type === 'session.status_terminated') break
  if (event.type === 'session.status_idle' && event.stop_reason.type !== 'requires_action') break
}
```